A salesperson at a wine importer notices that last week's newsletter did well and wants a list of exactly which customers opened it, with their names and email addresses, so he can phone them.

The Campaign Monitor connector for Claude won't supply that list. It can't see personal information about individual subscribers, and that covers names, email addresses and who opened what. Asking Claude to name the people who opened a campaign therefore gets no per-person answer through this connector. It also can't export subscriber data. What he can get for any sent campaign is its opens, clicks, bounces and unsubscribes, together with the content that went out and a screenshot of it. Campaign Monitor is the marketing platform for creating, sending and measuring campaigns that the connector links to Claude.